**Q: Checking my reading of the deployment example in plugin-dev's command-development skill: the later slash commands pull in the state file with an `@` reference, and the last one just deletes it. Correct?**

Correct. In `advanced-workflows.md` (`anthropics/claude-plugins-official`), the validation and execution commands both load the shared state with Claude Code's `@` file reference syntax:

```markdown
Reading state: @.claude/deployment-state.local.md
```

The validation command has `allowed-tools: Read, Bash` and updates the state to 'validated'. The execution command has `allowed-tools: Read, Bash, Write` and updates it to 'completed'. The cleanup command, with `allowed-tools: Bash`, ends the workflow by removing the file:

```markdown
Removing deployment state...
rm .claude/deployment-state.local.md

Deployment workflow complete.
```